**Worked example: one client deal through PandaDoc and Claude**

Suppose a consultant handles a new client's paperwork with PandaDoc. The PandaDoc connector's Claude Marketplace listing says that once a PandaDoc account is connected, the whole document workflow can be managed from inside the Claude conversation, so the consultant connects the account first. The requests below are the listing's own examples. The listing names its tools without matching them to requests, so each step mentions the tools whose names relate to it.

**Drafting.** The consultant asks Claude to prepare an NDA (non-disclosure agreement) from existing templates. The connector's tools for making and editing documents are `pandadoc_documents_create`, `pandadoc_documents_create_from_markdown` and `pandadoc_documents_update`.

**Sending.** Next comes a request to send a proposal to the client. The listed tool for sending is `pandadoc_documents_send`, and `pandadoc_documents_status_change` rounds out the five tools that create, change or send documents.

**Following up.** Later, the consultant asks which contracts are still waiting to be signed. The connector includes `pandadoc_documents_list` and `pandadoc_documents_search` for finding documents, and `pandadoc_documents_status_get` for reading status.

**Reviewing.** Finally, the consultant asks Claude to pull the complete audit trail for one document, a request that the listing says can be made for any document. The other tools for reading documents are `pandadoc_documents_details_get`, `pandadoc_documents_summary_get` and `pandadoc_documents_content_get`, which bring the reading and finding tools to six.